RollingUpdate is described as the default Kubernetes deployment strategy by the example Kubernetes Operations skill in plugin-dev's enterprise-devops sample plugin (anthropics/claude-plugins-official). It replaces pods gradually and suits standard deployments and minor updates:

```yaml
strategy:
  type: RollingUpdate
  rollingUpdate:
    maxSurge: 1
    maxUnavailable: 0
```

Recreate, the alternative the skill shows next, stops all pods and then creates new ones. It fits stateful apps that can't run multiple versions:

```yaml
strategy:
  type: Recreate
```